`async_tools.supported` in the Claude Models API indicates whether a model supports async tools, the feature for answering a slow tool call right away and sending its result later. A value of `true` doesn't mean every async request goes through. The API can still reject a request that has the `wait_20261101` tool or a `tool_result` block with `status: "running"` for another reason. Two examples are a call that can't be async and an organization with HIPAA readiness enabled.